When Claude edits a file or runs code in a claude.ai chat while Chat and Cowork unified (Cowork's features inside chat) is on, that chat can start being treated as a Cowork session. The Claude Enterprise analytics endpoint List User Activity, which needs the `read:analytics` scope, may then record subsequent messages under `chat_cowork_unified_metrics.sessions.message_count`. The field for unified-mode chat messages is `chat_cowork_unified_metrics.chat.message_count`. Because messages can shift from it into the sessions count, a direct comparison against `chat_metrics.message_count` should be avoided.